A consultant evaluating AI at nonprofits has a spreadsheet full of time savings and a feeling that it misses something. She wants to hear how a heavy user describes the benefit.

Devan Seamans, Head of Marketing and Technology at YMCA South Australia, addressed this in the organization's Claude case study. "Hours saved doesn't really capture it," Seamans said. "I'm delivering projects now that I've always wanted to do but never had the capacity for." By Seamans's account, a project that would have taken a week is now feasible in a day, often at a higher quality, "because Claude holds the organisational context I've built up over months." Seamans added that more use teaches more ways to integrate Claude into the day: "That compounds."